Keeping an orchestration plan as something readable, editable, savable and re-runnable is possible when the plan is code. Claude Code provides that through dynamic workflows, whose plan is a JavaScript script written by Claude. The trade is higher token use, since one run spawns many subagents and each of them is a full Claude Code agent. Workflows can be launched from the Python Claude Agent SDK with `claude-agent-sdk` 0.2.90 or later.